Samuel looks after the infrastructure of a weather data startup that runs on Google Cloud. He is adding the startup's encryption key to its Anthropic organization in Terraform and expects to fill in several separate fields to identify it.

Only one is available. In the Anthropic Terraform provider, the `anthropic_external_key` resource describes a Google Cloud key through `provider_config.gcp`, whose single field is `key_name`. The value is the full resource name of the Cloud KMS key.

```terraform
resource "anthropic_external_key" "example_external_key" {
  provider_config = {
    gcp = {
      key_name = "<full resource name of the Cloud KMS key>"
    }
  }
}
```

Samuel replaces the placeholder with his key's full resource name rather than a short label. He checks it carefully before applying, because a Google Cloud key's provider and `key_name` can never be changed.